Professional services revenue does not recur and typically carries lower margins, which is why Anthropic's guidance for analyzing private equity targets has it evaluated on its own. Gross margin is split across subscription, services and other streams, and the full cost to acquire, serve and retain a customer is worked out as fully loaded unit economics. These figures accompany a step-down from Revenue through Gross Profit and Contribution Margin to EBITDA (earnings before interest, taxes, depreciation and amortization). The `unit-economics` skill, in the private-equity plugin of anthropics/financial-services, calls this the margin waterfall.